**Q: What does the Theme examples plugin save?**

Anthropic's Theme examples plugin, which paints scenes behind the Claude Code desktop window, stores three things. First is the name of the theme you chose, per project, under the project folder's path; for a session in a linked git worktree, that path is the matching folder in the repository's main working tree. Second, when a session has a choice of its own, the theme name goes under the session's id, and the plugin keeps it for the 200 sessions that chose last. Third, if you turn off the fireworks show that goes off when Claude says "merged", it stores that too. The theme being previewed is held only in the session's in-memory state, which ends with the session.